Since a plan's context window (Claude's working memory for one chat) has a fixed size, users gain room only by using it well. For people who work in Claude projects, one routine habit benefits both that space and their usage limits: look for material that the work no longer actively relies on and take it out. This is the practice of removing unused project files, and it should be repeated regularly.